The permission setting in Claude's message box controls how independently Claude works in the merged Cowork-and-chat experience. Auto keeps working without asking about each step, with automated safety checks before most actions; it is rolling out as the default on Pro, Max, Ultra, and Team. Manual asks before taking actions and is the Enterprise default, except in the Cowork side panel in Chrome. The setting covers the whole conversation and can be changed at any time. Users can stop or redirect Claude mid-task, and should stay close and review work with real consequences, like sending messages or changing important files.